**Mobile apps and plugins in Claude connector sign-up**

A user who adds your connector in Claude for Android or Claude for iOS gets no offer to sign up with a Claude account. A user who adds a plugin (connectors and tools bundled together) that holds your connector among others also sees nothing at that moment, though the offer may show up afterward while the plugin is being set up. The offer in both cases is the **Continue with Claude** dialog box from sign-up from your connector, a beta feature.